Where does the question string go in a C# request to the Claude API? It becomes the `Content` of a `UserMessageParam`, which sits in square brackets as the value of `Messages`. Beside it, the quickstart assigns `1000` to `MaxTokens` and `Model.ClaudeOpus5_6` to `Model`. These three properties belong to `MessageCreateParams`, and the Anthropic C# SDK sends that object when the program awaits `client.Messages.Create`.

```csharp
var client = new AnthropicClient();

var request = new MessageCreateParams
{
    Model = Model.ClaudeOpus5_6,
    MaxTokens = 1000,
    Messages =
    [
        new UserMessageParam
        {
            Content = "Give me a short packing list for a hiking trip.",
        },
    ],
};

var message = await client.Messages.Create(request);
```